**We've got a vendor negotiation coming up and I'd love some background on the supplier first. Does the Tropic plugin give Claude anything aimed at that, or is it all price comparison?**

It goes beyond price comparison. Five of the 14 tools in Tropic's Claude marketplace listing are named for suppliers, negotiation and insights. Two carry the supplier in their names: `get_supplier_intelligence` and `list_supplier_products`. One, `get_negotiation_playbook`, is named for negotiation. The remaining two, `list_expert_insights` and `list_market_insights`, are named for expert and market insights. They sit alongside Tropic's price benchmarking tools, such as `run_price_benchmark`. To use them, connect Tropic through the "Add to Claude" option on the listing.